A backend lead notices that junior developers often ask Claude Code about login flows and access rights. He would like relevant warnings to appear whenever such a request is typed, before any work begins.

Claude Code's UserPromptSubmit hook event fits this need. It runs when the user submits a prompt, and it is used to add context to prompts, validate them, or block them. The hook-development skill in Anthropic's plugin-dev toolkit gives a prompt-based example, meaning an LLM evaluates a natural-language instruction. The hook checks whether the prompt discusses auth, permissions, or API security and returns warnings if it does. In a plugin's `hooks/hooks.json`, this block goes inside a `{"hooks": {...}}` wrapper.

```json
{
  "UserPromptSubmit": [
    {
      "matcher": "*",
      "hooks": [
        {
          "type": "prompt",
          "prompt": "Check if prompt requires security guidance. If discussing auth, permissions, or API security, return relevant warnings."
        }
      ]
    }
  ]
}
```